**Q: A few laptops migrated to Claude Enterprise on an old Claude Desktop build. Does updating now fix everything retroactively?**

Updating catches up on some things, but not all. A computer that migrated from your cloud provider on a release earlier than Claude Desktop 4.16336.0 writes the migration status file once it updates, provided that the `importThirdPartyHistoryIntoOrgUUID` key is still deployed on it.

If the migration ran on a release before 3.1623.0, the update also adds plugin marketplaces. It does not, however, add folders to the sessions and projects that the computer already migrated. For the computers that haven't moved yet, install 4.16336.0 or later before the configuration change, because work migrates on the version present when the user first opens Claude Enterprise.